After a ceramics marketplace moved its listing tagger to short-lived credentials, the deployment template kept one relic: a line reading `ANTHROPIC_API_KEY=""`, left as a placeholder "in case we roll back."

That line is risky under Workload Identity Federation (WIF), the mechanism that exchanges an identity provider's JWT for a Claude API token. In the Anthropic SDK's credential order, `ANTHROPIC_API_KEY` and `ANTHROPIC_AUTH_TOKEN` come second and override federation entirely, while the federation variables come fourth. A leftover real key means WIF is bypassed. Blanking the variable is no safe substitute, because a variable set to an empty string can still occupy its slot in the precedence chain.

When migrating from API keys, the developer removes the line from the template and unsets both variables wherever the tagger is launched:

```bash
unset ANTHROPIC_API_KEY
unset ANTHROPIC_AUTH_TOKEN
```